An organization on the Enterprise plan may want a specific person to look after how Claude Tag is set up in one Slack channel: its plugins, connections, repositories, and default model, all adjusted on the channel's Configure page. An Owner can hand out that responsibility. A Claude Tag admin can do it too, provided the admin's role has **Identity & Access** set to **Can manage**. The person named for the channel is a channel manager.